No change runs until Claude has asked the user to confirm it, and newly created campaigns, ad sets and ads start paused. Both rules come from the Claude marketplace listing for Windsor.ai, the plugin that queries 350+ data sources and edits ads, posts and listings. The confirmation step applies to every change made through the plugin, while the paused state applies to new campaigns, ad sets and ads.